The help-desk macro for a social-media caption planner reads, "For questions about AI charges, please contact Anthropic." It seemed reasonable, because Anthropic bills those charges to the customers' own Claude organizations.

The macro sends people to the wrong place. With Linked billing, the beta Claude Platform OAuth feature behind those charges, the company operating the app supports its customers for everything about the app, and that includes the Claude usage billed to them. Anthropic gives these customers only two things: the approval page, and the Linked platforms page in their Claude Console. All other questions about the app come to you.

The team should rewrite the macro so that its own staff answer questions such as why a week's usage was high or why a request was refused, and it should tell customers how to reach them.